A 700,000-word collection of text would come in under 1M tokens on older Claude models, which fit about 750k words in that many tokens. The same collection would likely run over on newer ones, where 1M tokens holds roughly 555k words, or around 2.5M Unicode characters. The reason is a change in how text is tokenized: the current Claude tokenizer, which arrived with Claude Opus 4.7.